**The previews demo ends once Claude gives its final branding plan. I'd like users to follow up with things like "actually make the purple darker". Do I have to rewrite the question handling?**

You don't. The AskUserQuestion HTML previews demo covers a single prompt-to-plan flow: one prompt goes in, Claude asks its clarifying questions, presents a plan and ends. To keep the conversation open afterward, switch to streaming input in the Claude Agent SDK.

Your `canUseTool` handler, which intercepts `AskUserQuestion` calls and relays them to the browser, stays exactly as it is. Only the way you feed prompts in changes. Users can then send follow-ups such as "show me that with a serif instead" after the plan appears.